# Decision guide: Claude for iOS, matched to the goal

Claude for iOS is the Claude app for iOS and iPadOS devices. The right action depends on what a person is trying to do.

**"I want the app and I don't want to search for it."** Open https://apps.apple.com/us/app/claude/id6473753684. That address goes straight to the app's App Store listing and is the alternative to searching for "Claude by Anthropic".

**"I looked in the App Store and it isn't there."** One of three conditions may apply: the person is in an unsupported region, the device is unsupported, or the installed version of iOS is unsupported. The supported versions are iOS 18.0 and above and iPadOS 18.0 and above.

**"I want the app off my device."** Press and hold the app on the home screen until menu options show, choose "Remove App", and then choose "Delete App" from the next options. An active paid Claude subscription is not canceled automatically by this.

**"I want to end my paid Claude subscription."** Deleting the app does not accomplish this. The subscription has to be canceled separately by following the Claude Help Center article titled "How do I cancel my paid Claude subscription?".

**"I want to remove the app and end the subscription."** Do both things: delete Claude for iOS through "Remove App" and "Delete App", and also follow the Help Center's cancellation instructions for the paid subscription.